**We finished a project and want to retire its workspace in the Claude Console. How do I do that, and do we lose the historical data?**

Archive it, and the history stays. In the Claude Console, open the workspace's **More actions** menu (three dots) and select **Archive workspace**. This deactivates the workspace and keeps its historical data for reporting.

The workspace's keys remain visible as well. The Admin API, which manages an organization programmatically, still lists them, marked as archived.

Confirm that nothing depends on the workspace first. Archiving can't be undone, and it archives every Developer API key created for that workspace within seconds. The default workspace can't be archived at all.